**Does `maxLength` stop Claude mid-string?**

*I put a 60-character cap on a headline field using the PHP SDK's structured outputs. My understanding is that the API makes it impossible for Claude to write more than that.*

```php
#[Constrained(maxLength: 60)]
public string $headline;
```

That isn't how this argument works. `maxLength` is an SDK-validated constraint, and the API doesn't enforce it. The PHP SDK does three things with it: it takes the keyword out of the schema that it sends, it appends the constraint to the field's description so that Claude can read it, and it validates the response against the limit in your code.

Four other `#[Constrained]` arguments get identical treatment: `minimum`, `maximum`, `multipleOf` and `minLength`. By contrast, `description`, `format`, `const`, `itemClass` and `minItems` (0 or 1 only) stay in the schema and are enforced by the API.